`claude-lock.json` is a file used by `ant apply`, the Anthropic CLI command that keeps Claude Platform resources such as agents and vaults as version-controlled files. The same command takes these six flags:

```
--lock-file
--upgrade
--prune
--force
--yes
--dry-run
```

Each of them is passed to `ant apply` on the command line.